**"Completed," with twelve recipes missing**

A meal-planning app had an agent convert 400 recipes to metric units. The job reported success, yet twelve recipes were unchanged.

The job was a workflow run in Claude Managed Agents (beta): an execution of a program that runs many agents, each in its own session thread. It ended with this `result`:

```json
{"type": "completed"}
```

That value says only that the workflow finished running. It carries no verdict on whether the work passed. A run can end `completed` although work on its threads failed, or a thread couldn't be created.

To locate the failures, read the events of each of the run's threads, which are those whose `session.thread_created` event had the run's `workflow_run_id`. Telling the session's agent to report what failed also helps, since the program can handle a failure and continue.